When an integration has to remove a user device from a Zoom Room, the Zoom Rooms API call names both the room and the device in its path, relative to `https://api.zoom.us/v2`:

```
DELETE /rooms/{roomId}/devices/{deviceId}
```

In the endpoint inventory of the Zoom plugin for Claude (`rooms.md`, in the anthropics/knowledge-work-plugins repository), this call is summarized as "Delete a Zoom Room user device" and carries the operation ID `deleteDevice`.